A proxy system for securely managing internal credentials, built by an Anthropic engineer, proved to be vulnerable to SSRF attacks. Anthropic described the case on August 6, 2025, and said the problem was fixed promptly after being flagged. The warning was raised automatically by the security review GitHub action for Claude Code, which reviews new pull requests for vulnerabilities.